Deploying a hook to each device's Claude Code managed settings is not always the last step in Claude Desktop on 3P. Some Code sessions get their configuration from another place and follow it by default, so the hook has to be written there as well. The two places to check are server-managed settings and the `code` settings of a Claude apps gateway. If Code sessions get either one, add the hooks to it.